SEP-2567, a Model Context Protocol (MCP) proposal created on 2026-03-11, argued that sessions had failed to settle on a consistent meaning after more than a year in the spec. Clients scoped them differently: some per tool call, some per application launch and some per page load. Almost none resumed a session. As a result, the author of an MCP server had no way to predict the scope or lifetime of a session once an arbitrary client connected, and the session was unreliable as a container for application state.